**Status is `draining` and delete returns `external_storage_in_use`. Should I poll until it's deletable again?**

Polling won't get you there. With customer-owned storage on Google Cloud Storage in Enterprise Frontier Safeguards (beta), the Admin API deletes an External Storage, Anthropic's record of your bucket, only if no workspace has ever used it. Such a record has the status `pending_configuration` or `available`.

An `error.details.error_code` of `external_storage_in_use` means that a workspace has used your bucket. From then on, the status stays `active` or `draining`, even after the last workspace is detached. Contact your Anthropic account team instead of retrying the delete.